**New teammate needs read-only access to Safety Cases in S3. Where does the grant go?**

Put it in that user's own IAM policy. The resources created by the setup file for Enterprise Frontier Safeguards (EFS, in beta) stay exactly as they are.

Reading Transcripts and Safety Cases takes three permissions:

1. `kms:Decrypt` on the bucket's key.
2. `s3:GetObject` under `transcripts/`, `review-cases/`, `review-responses/`, `review-summaries/` and `review-notices/`.
3. `s3:ListBucket` on the bucket, with an `s3:prefix` condition that restricts listing to those five prefixes.

Keep the S3 grants that narrow. Your users shouldn't get S3 access to any other prefix in the bucket.